One Linux box behind the counter of a print shop runs the containers that let Claude check the press schedule. The identifier was wrong, an administrator issued a replacement token, and the owner's nephew wants proof that it really landed on disk.

On Docker Compose, a Claude Enterprise MCP tunnel keeps its connect token in `data/connect-token`. From the install's deployment directory, he runs:

```bash
(
  sudo -v && printf 'Connect token: ' && read -rs TOKEN; echo
  [ -n "$TOKEN" ] && printf %s "$TOKEN" |
    sudo install -m 0400 -o 65532 -g 65532 /dev/stdin data/connect-token &&
    sudo ls -l data/connect-token
)
```

The file gets mode `0400` with owner and group `65532`. The closing listing is the proof: it should show the current time and a size above zero. This step is skipped when the install's connect token is already on the correct tunnel's page, and an added host waits until a later step calls for it.